Editing a model reference, or tuning prompt caching, adaptive thinking, compaction, tool use, batch, files, citations or memory in a file, brings Claude API reference material into play with no command typed. So does a Python import of `anthropic` or a TypeScript/JavaScript import of `@anthropic-ai/sdk`. Asking Claude for help building, debugging or optimizing with the Claude API, an Anthropic SDK or Managed Agents (beta) has the same effect. These are the automatic triggers of the `claude-api` skill.